Ten days after last touching it, a developer at a podcast hosting company sends a new message to an old agent session that had been refactoring the feed generator. The repository is there, but the agent's scratch notes and benchmark results have vanished.

This matches how self-hosted Claude Managed Agents works on Docker Compose. The stack removes a session's `/workspace` volume 7 days after its last turn when the session is idle with no tool call waiting. A session that continues without its volume gets new clones of its Git repositories and none of its other files.

The repository he sees is a new clone, which explains why it survived while the notes didn't. To preserve work across long gaps, have the agent upload files or run `git push` before the session goes quiet, or lengthen the idle retention with `CMA_SANDBOX_WORKSPACE_KEEP` in `.env`.